An operations lead will have to merge a target company into her own if a deal closes, and she wonders what an early profile can tell her about that job. The Corp Dev (Corporate Development) template in the S&P Global plugin's tear-sheet skill addresses it in Integration Considerations, a section built around four themes.

Key risks cover customer concentration, key-person dependency and indicators of technology debt. Integration complexity looks at geography, where a multi-country footprint is harder, along with employee count and the number of products. Synergy signals are shared customers, complementary products and overlapping technology vendors. Open questions list what a corporate development team would need to diligence, meaning investigate, before making a bid. For her planning, the complexity bullet is the closest match, while the risks bullet flags dependence on particular customers or people.